Can retry code that redeems a refusal's token be carried over to Managed Agents? It can't. With Managed Agents, a refused turn needs different handling, covered by the Claude Platform guidance on refusals and fallback. The token that cuts the cost of retrying on a second Claude model belongs to fallback credit, a beta enabled with `fallback-credit-2026-07-01`, and that feature is available exclusively on the Messages API.